Every Monday, Anneke, a support engineer, downloads the troubleshooting guides from her team's repository and drags them into her Claude project, because last week's versions are already stale.

Claude Desktop on third-party inference can do this for her in version 20.12914.0 or later. Users can add files from a GitHub repository to a project. Claude Desktop uses her sign-in to the local GitHub connector, the GitHub server built into the app, to copy the files into the project's folder on her device. When the repository changes, she clicks **Sync now** to get the newer versions. The feature isn't available if her admin has set `projectCoordinatorEnabled` to `true`, or has set `get_file_contents` to `"blocked"` in the connector entry's `toolPolicy`.